`anthropic.claude-haiku-4-5` and `global.anthropic.claude-haiku-4-5-20251001-v1:0` both name Claude Haiku 4.5 on Amazon Bedrock, but each belongs to a different offering. The short one, `anthropic.claude-haiku-4-5`, is the ID on Amazon Bedrock. The long one, with the date `20251001` in it, is the ID on Bedrock's `bedrock-runtime` endpoint, which provides the InvokeModel and Converse APIs.

```
anthropic.claude-haiku-4-5
global.anthropic.claude-haiku-4-5-20251001-v1:0
```